**Q: The REST path is /v1/organizations/federation_issuers, so I tried `client.beta.organization.federation_issuers` in Python. Is that the right attribute?**

A: No. The Anthropic Python SDK nests this beta resource under `federation`, so the attribute is `client.beta.organization.federation.issuers`. Its create, read and update methods map to the API like this:

- `create(**params)` sends POST /v1/organizations/federation_issuers.
- `retrieve(federation_issuer_id)` sends GET /v1/organizations/federation_issuers/{federation_issuer_id}.
- `update(federation_issuer_id, **params)` sends POST to that same per-issuer path.
- `list(**params)` sends GET /v1/organizations/federation_issuers.

`list` returns `SyncPageCursor[BetaFederationIssuer]`, and the others return a single `BetaFederationIssuer`. With `client` as your SDK client:

```python
issuers = client.beta.organization.federation.issuers.list()
issuer = client.beta.organization.federation.issuers.retrieve(federation_issuer_id)
```